`BetaContextManagementConfig` is the configuration type passed to `.contextManagement(...)` for context editing in the Claude API Java SDK. It is a beta-endpoint type: the import comes from `com.anthropic.models.beta.messages`, and the request goes through `client.beta().messages()`. The `MessageCreateParams` for such a request has to be the one from the same beta package.

```java
import com.anthropic.models.beta.messages.BetaContextManagementConfig;
import com.anthropic.models.beta.messages.MessageCreateParams;
```